# Code review: options for an unattended review agent

The submission below configures a Python Claude Agent SDK reviewer for cron. Comments compare it with the Claude Cookbook's scheduled repository reviewer.

```python
def block(input_data):
    return {"permissionDecision": "deny"}

options = ClaudeAgentOptions(
    cwd=str(repo),
    allowed_tools=[f"Read(/{repo}/**)", "Glob", "Grep"],
    permission_mode="dontAsk",
)
```

**1. Set `tools`.** `allowed_tools` governs which calls skip the permission prompt. Which built-in tools exist is decided by `tools`. Add `tools=["Read", "Glob", "Grep"]` so that the agent has no write tool.

**2. Isolate MCP.** As written, servers configured on the machine or account would attach, and their tool definitions would enter every request. `strict_mcp_config=True` admits only servers declared in these options.

**3. Isolate settings.** `cwd` is the reviewed repository, so add `setting_sources=[]`. That keeps its `.claude/settings.json` and `CLAUDE.md` out of the session, along with the machine's filesystem settings, and the job behaves alike on a laptop and the cron host.

**4. Bound the run.** Add `max_turns` for the agentic loop and `max_budget_usd` for spend. Going over either produces `error_max_turns` or `error_max_budget_usd`, raised as `ResultError` (`claude-agent-sdk` 0.2.140 or later). The budget stop comes after spend has passed the cap, so a cycle can end above it.

**5. Fix the hook shape.** A PreToolUse callback is async, takes three arguments, and reads `tool_name` and `tool_input` from `input_data`. A denial is nested under `hookSpecificOutput`, and calls that are not denied get `{}`:

```python
async def deny(input_data, tool_use_id, context: HookContext):
    pattern = (input_data.get("tool_input") or {}).get("pattern")
    if input_data.get("tool_name") == "Glob" and isinstance(pattern, str) and "{" in pattern:
        return {
            "hookSpecificOutput": {
                "hookEventName": "PreToolUse",
                "permissionDecision": "deny",
                "permissionDecisionReason": f"glob pattern may leave the repository under review: {pattern}",
            }
        }
    return {}
```

This shows a single check. A full hook also needs path checks, and it must be registered through `hooks` with a `HookMatcher`.